**I'm new to the LawY plugin for Claude. Which of its tools help Claude find a document and then actually read it?**

Six of the LawY MCP server's tools cover finding and reading. The LawY MCP server is what lets Claude work with your LawY legal matters through the plugin in the Claude marketplace. Four tools handle listing and search: `list_granted_matters` for matters, `list_granted_folders` for folders, `list_granted_documents` for documents, and `search_granted_documents` for searching documents. Two tools handle reading: `read_document_text` and `read_original_document`. LawY's marketplace listing adds that document content is indexed for both keyword and meaning-based search.